**Does the beta tool runner still take `top_k`?** I was told only plain `messages.create()` lost the sampling arguments in the `anthropic` Python SDK 1.x.

The removal is wider than that. In 1.x, the sampling parameters `temperature`, `top_p` and `top_k` are gone from `messages.create()`, `messages.stream()` and `messages.parse()`, from the same three methods under `beta.messages`, and from `beta.messages.tool_runner()`. Passing any of them as a keyword argument to these methods raises a `TypeError`.

When upgrading from 0.x, the default fix is to delete the argument:

```python
# 0.x
client.beta.messages.tool_runner(..., top_k=40)

# 1.x
client.beta.messages.tool_runner(...)
```

One exception exists. If the code sends API version `2023-06-01`, pins a model that accepts the setting, and visibly depends on it, the value can move into `extra_body` and stay in the request.